Which connector should IT look at first? A farming cooperative's developer is building a ranked queue from what staff have asked for in Claude Enterprise, and needs both the open items and a sense of demand.

The Admin API's Connectors API splits this into two levels. `GET /v1/organizations/connector_requests` gives one entry per connector that current members asked for, with a status of `pending`, `approved` or `denied` and who decided. Appending `/{directory_connector_id}` retrieves a single entry. `GET /v1/organizations/connector_requests/{directory_connector_id}/requesters` gives one entry for each time a current member asked, so a row count measures asks, not necessarily distinct people. The queue keeps `pending` entries and fetches their requesters using each `directory_connector.id`.

The API is in beta for Claude Enterprise, isn't available with HIPAA readiness enabled, and needs `anthropic-beta: ce-connectors-2026-09-16`. A Compliance Access Key with `read:compliance_org_data` works while the Compliance API is on.